# Scenario: an added Docker Compose host loses `data/`, and a backup exists

An operator runs a Claude Enterprise MCP tunnel on two Docker Compose hosts: the first host and one added later. A disk failure wipes all of `data/` on the added host. A current backup of that directory is available, so she restores it and has no need to rebuild.

**Restoring the directory.** She puts `data/` back with the same owner and mode that it had before.

**Refreshing the server certificate.** A certificate that comes out of a backup can be expired, so it must be updated before the containers are created. She reads three cases in order and takes the first match:

1. The install uses its own server certificate: copy the current one in with the copy command from certificate setup.
2. The host is an added host: copy the certificate from the first host.
3. The host is the first host: run the renewal command from the deployment directory.

Her install doesn't use its own server certificate, so case 2 matches and she copies from the first host. Had the first host failed, she would have run this:

```bash
docker compose run --rm -T setup renew-cert --output=dir:/data --renew-before=720h
```

**A shortcut she rejects.** The setup component writes its certificate authority (CA) and the proxy's server certificate to `data/`, and it keeps a CA that it finds there, so running it looks like a quick way to get a certificate. Setup belongs only on the first host. On an added host, it can add a second CA to the tunnel and replace that host's certificate.

**Finishing.** She creates both containers again.

For a research preview tunnel in claude.ai, these steps hold only on release 3.0.0 or later.